A board-game companion app sends the same long rulebook to Claude Opus 4.6 with every player question. Its developer sees that she pays the full input rate of $5 per million tokens (MTok) for identical text again and again.

Prompt caching on Claude Platform fits this pattern: content is written to a cache and later read back at a lower price. For Claude Opus 4.6 the rates are:

| Operation | Price |
| :--- | :--- |
| 5-minute cache write | $6.25 / MTok |
| 1-hour cache write | $10 / MTok |
| Cache read | $0.50 / MTok |

A write costs more than ordinary input, while a read costs 10% of this model's base input price. For a 100,000-token rulebook, uncached input is $0.50, a 1-hour write is $1.00, and a read is $0.05. The 10% ratio holds for Claude Opus 4.6 but not for every Claude model.